**Q: Our identity provider expects the client secret over HTTP Basic when tokens are refreshed. Can a Managed Agents `mcp_oauth` credential do that, and where are refreshes sent?**

It can. Set `refresh.token_endpoint_auth.type`, the field that says how the refresh call authenticates, to `client_secret_basic`. The alternatives are `client_secret_post`, which puts the client secret in the POST body, and `none`, for a public client.

Every refresh request from Anthropic goes to the URL in `refresh.token_endpoint`. That must be the token endpoint of the OAuth flow that issued your refresh token. Check it before you create the credential, because the field can't be changed afterward. Vault credentials in Claude Managed Agents are beta, under the header `managed-agents-2026-04-01`.